Oksana's database migration has been open for days, with stubborn test failures that Claude kept trying to fix. This morning a comment says it reached a limit on the pull request, and it has stopped working there.

PR Steward, the Claude feature that attempts to fix failing checks and merge conflicts, has hit the repository's spend cap. At the cap, it stops on that pull request, and spend can pass the cap before it stops. A person with write access can start it again, and it then has the full cap to spend.

The cap isn't a lifetime total for a long-lived pull request like hers. When PR Steward works on one for more than about a week, it can start a new cloud session, and the full cap applies again. The spend cap is changed in the repository's **Edit** dialog on the **Claude Ship** page.